Finding relevant Rystad Energy documents and checking when Rystad's analytics library was last synced are the two jobs Claude can do through one connector. Two tools are provided for this work:

```
get_relevant_documents
get_latest_sync_date
```

Both belong to Ask Analytics, the Rystad Energy connector on the Claude marketplace.